AWS Bedrock, one of the providers that Claude Code Action (`anthropics/claude-code-action`) can use to reach Claude, automatically uses cross-region inference profiles for certain models, according to the action's cloud providers documentation. That behavior comes with a requirement. For a model served through such a profile, you need to request access to the Claude models, and be granted it, in all regions that the inference profile uses.